**Q: We're two generations behind, on Claude Sonnet 4.6. Which step up the Sonnet line delivered more?**

The second one, by a wide margin. Anthropic measured both steps on its SWE-bench Pro subset with each model at default effort:

- Claude Sonnet 4.6 to Claude Sonnet 5: 5 more points, 16% less per solved task.
- Claude Sonnet 5 to Claude Sonnet 5.5: about 10 more points, 87% less per solved task. Priced at Sonnet 5's rates, the reduction is still 85%.

Don't budget from the 87% figure, though. It comes from a coding benchmark, and for most work the saving from Sonnet 5 to Sonnet 5.5 is up to 30%.